An irrigation-advice service for farmers runs on Azure Functions. Its developer clicked through the Claude Console's **Connect workload** wizard without touching the **Token issuer** selector, and now every login to the Claude API is refused. The selector defaults to v1, while the decoded Microsoft Entra token shows `ver` as `2.0`. Workload Identity Federation (WIF) requires the federation issuer's registered `issuer_url` to equal the token's `iss` claim exactly. In a v2.0 token that claim is `https://login.microsoftonline.com/<TENANT_ID>/v2.0`, so the issuer for this managed identity workload should read:

```json
{
  "name": "azure-prod-tenant",
  "issuer_url": "https://login.microsoftonline.com/<TENANT_ID>/v2.0",
  "jwks": { "type": "discovery" },
  "max_jwt_lifetime_seconds": 86400
}
```

Had the decoded `ver` been `1.0`, the token would be a v1.0 token, and the v1.0 setup would apply instead of this one.